Reading files, running tools and reasoning over an entire task all consume tokens, and a plain Q&A exchange does not involve that chain of steps. Anthropic used this difference to explain why per-task token use is higher for agentic tools than for chat. The comparison comes from its article "Manage costs and demonstrate ROI for Claude Code on Google Cloud", and the agentic tool in question is Claude Code.